**Q: I keep seeing Claude API features marked "beta". How do I actually switch one on?**

You opt in per request with a beta header. On the Claude API, beta headers let you use experimental features and new model capabilities ahead of their arrival in the standard API. There are two ways to name the beta you want. Over raw HTTP, add an `anthropic-beta` header whose value is the beta's name. With a Claude client SDK, pass the name in the `betas` parameter instead. Each beta feature has its own name, given in that feature's documentation, and you need to send that string exactly as written. Context editing, for example, is turned on with `context-management-2025-06-27`:

```http
anthropic-beta: context-management-2025-06-27
```